**Sending a message list to Claude on Amazon Bedrock in Python**

*Q: I've built my list of user and assistant messages. Which call actually sends it to Claude on Bedrock?*

Use `client.converse`, passing the model's identifier as `modelId` and your list as `messages`. Here `client` is your Amazon Bedrock client and `model_id` holds the ID of the Claude model you're calling. Since you'll make this call on every turn, it's convenient to wrap it in a `chat` helper that hands back just the reply text:

```python
def chat(messages):
    response = client.converse(
        modelId=model_id,
        messages=messages
    )
    return response["output"]["message"]["content"][0]["text"]
```

After that, `answer = chat(messages)` gives you Claude's reply text. Pass the whole conversation list each time, because Bedrock and Claude keep nothing from earlier calls.